# Decision guide: what should fail your scan-plugins job?

Out of the box, the scan-plugins GitHub Action from anthropics/claude-plugins-community blocks nothing: findings are `::warning` annotations plus a step-summary table. Each kind of enforcement is a separate choice.

**To block policy failures from the Claude review,** set `fail-on-findings: true`. Annotations into `marketplace.json` become `::error`.

**To stop unreviewed entries from passing,** the same input is enough. An entry is "not assessed" after a clone failure, an error, a timeout, when it is too large, or when the answer isn't exactly a verdict. The log then carries a short redacted diagnostic, never the raw model output. A plugin also goes unreviewed if it has:

- a non-text file other than a small zip archive, image, font or document
- a submodule, a Git LFS file or another git filter
- a symlink that doesn't lead straight to one of its own files
- names that differ only in case
- one file with too much text for a part (one piece of a split review), more than 40 parts, or over 5,000 files

**To block MCP servers launched from floating package specs,** set `fail-on-unpinned-autoexec: true`, which fails the job on any non-waived floating launcher. The static pin check detects these regardless, with a `::warning` per server and an `Unpinned auto-exec` summary column; the input changes only severity.

**To block entries that the pin check could not read,** gate on `assessed` yourself. If `.mcp.json`, `plugin.json` or the `.claude-plugin` folder is committed as a symlink, or a manifest is stored through git LFS, the entry gets a `pin-state not assessed` warning and `assessed: false` in the `pin-scanned` output. The job does not fail on this, even with `fail-on-unpinned-autoexec: true`.